`extra_query`, `extra_body` and `extra_headers` are keys under `request_options:` in the Anthropic Ruby SDK. They add undocumented or extra query parameters, body parameters and headers to a request to any endpoint. On the response side, bracket syntax reads properties that are undocumented.

```ruby
anthropic = Anthropic::Client.new
value = "example"
message =
  anthropic.messages.create(
    max_tokens: 1024,
    messages: [{role: "user", content: "Hello, Claude"}],
    model: :"claude-opus-5-6",
    request_options: {
      extra_query: {my_query_parameter: value},
      extra_body: {my_body_parameter: value},
      extra_headers: {"my-header": value}
    }
  )

puts(message[:my_undocumented_property])
```